**I heard Pensive was started by a professor who wanted to automate grading. Is that the origin story?**

That's not how it began. Yoonseok Yang, co-founder of Pensive, started the company while he was still an undergraduate at UC Berkeley, after experiencing the limits of a large university as a student. He described the problem this way: "UC Berkeley is a huge public school where the student-to-teaching assistant ratio and support are limited compared to private or smaller schools." According to Anthropic's case study on Pensive, that experience showed how difficult it is for students in large educational environments to get personalized help. Pensive now uses Claude to build AI teaching assistants for higher education.